**Responding when a slash command gets no operation**

A user may type a Claude Code slash command and leave out the operation it needs. The command can check for an empty first argument with `if [ -z "$1" ]`, announce "No operation specified", briefly describe each available operation and stop after showing how to call it:

```markdown
  Usage: /command [operation] [target]

  Examples:
    /command analyze src/
    /command fix src/app.js
    /command report

  Run /command help for more details.

  Exit.
fi
```

Only a call that supplies an operation reaches the rest of the command. Anthropic's plugin-dev plugin names this the "Contextual Help" pattern, in the `documentation-patterns.md` reference of its command-development skill.